Hana leads a mobile team and notices that a restricted script can change source files freely but cannot touch the editor settings folder. A colleague working in a secondary git checkout on Linux asks what else is locked.

Anthropic Sandbox Runtime (srt) has a list of always-blocked directories that refuse writes even inside an allowed write path. The IDE directories are `.vscode/` and `.idea/`. The Claude config directories are `.claude/commands/` and `.claude/agents/`. For git, the list covers `.git/hooks/` and `.git/config`. None of them needs a `denyWrite` entry.

The colleague's case differs slightly. When the working directory is a worktree or a submodule, its `.git` is a file instead of a directory. On Linux, srt blocks that file: a sandboxed command can read it but cannot change, move or remove it.